**We usually add bots to our ruleset's bypass list so they don't get blocked. Should the Claude app go there for PR Steward?**

No. When you add branch rules for PR Steward, which pushes commits to pull requests, leave the Claude GitHub App out of the ruleset's bypass list. If you're on GitHub Enterprise Server, the app in question is the one your organization created, so check for that name.

There is a second identity to watch when PR Steward runs in a self-hosted environment: the runner's git identity must stay off the bypass list as well. Review the list before you turn PR Steward on and remove either entry if you find it.